A finance director at a construction firm has watched the replacement of her company's aging project system get postponed year after year. She wonders whether AI-assisted rebuilding only shortens the schedule or changes whether such a project gets approved at all.

Anthropic's customer case study of LG CNS, the IT services arm of LG Group, addresses this. LG CNS modernizes legacy enterprise systems with Claude Code, and the case study says the most meaningful change for its customers is not speed. Migrations they had deferred for years have become realistic options. Customers had held back because of cost, risk and a shortage of specialists, and these projects are now discussed as executable transformation roadmaps instead of open-ended risks. In one example, LG CNS rebuilt a Korean construction company's 20-year-old project management system between November 2025 and June 2026, at roughly 50% of a conventional rebuild's cost.